At a manufacturing plant, outbound traffic from office computers passes through an intermediary server, and the network technician needs the Claude app to use it too. One site has a fixed address for that server, while another publishes an auto-configuration file.

Claude Desktop on 3P (third-party) has a managed-configuration key for each case, both in the Connection category. For the fixed address she uses `egressProxyUrl`, shown in the app as "Proxy server URL". For the auto-configuration file she uses `egressProxyPacUrl`, shown as "Proxy auto-config (PAC) URL".

Unlike most Connection keys, neither carries the Admin Console badge, the mark for keys that also work with that kind of deployment. The standard routes apply unless a label in the key's entry says otherwise: an MDM (mobile device management) profile, the local configuration file, or a bootstrap server.